# Migration note: moving from `mcp-client-2026-09-15` to image support

An application that uses the MCP connector, the Messages API beta for calling remote Model Context Protocol servers, gets no tool images under `mcp-client-2026-09-15`. Charts and screenshots require `mcp-client-2026-11-21`. This note lists the changes for a Python codebase.

**1. Replace the header.** The new value must be the request's only MCP beta header. Sending it together with another `mcp-client` header produces a 400 error.

```python
import anthropic

client = anthropic.Anthropic()

response = client.beta.messages.create(
    model="claude-opus-5-6",
    max_tokens=4096,
    messages=[{"role": "user", "content": "Chart our revenue by quarter."}],
    mcp_servers=[
        {
            "type": "url",
            "url": "https://example-server.modelcontextprotocol.io/sse",
            "name": "example-mcp",
            "authorization_token": "YOUR_TOKEN",
        }
    ],
    tools=[{"type": "mcp_toolset", "mcp_server_name": "example-mcp"}],
    betas=["mcp-client-2026-11-21"],
)
```

The URL and token are placeholders for a server that can draw a chart. Claude then receives each image and the response includes it, except where the API leaves one out.

**2. Review the server list.** Images go to Claude ahead of any inspection by application code and may carry text meant to steer it. Remove any server the team does not trust.

**3. Update every call site that continues a conversation.** Follow-up requests return the assistant message unchanged and keep sending `mcp-client-2026-11-21`. If one code path still sends an older `mcp-client` header, its request fails with a 400 error as soon as the history holds an image in an `mcp_tool_result` block. The same applies to a rollback: conversations that already contain images cannot be replayed under the old header.

**4. Account for growing histories.** Each tool image sent back in a later turn counts toward that request's image limits, so a long conversation with many charts uses up more of the allowance.